A freelance marketplace is adding an agent that reconciles invoices and can send payouts to contractors through the company's own payout tool. Most of its tools are checked automatically by the server, and the developer asks whether that is enough for this one.

It is not. In Claude Managed Agents (beta), a person should approve each call to a tool that can move money, such as one for payments, withdrawals, transfers or payouts. Set that tool's permission policy to `always_ask`, which holds every call for approval:

```json
{"type": "always_ask"}
```

Neither alternative fits. `always_allow` lets calls through without a check, and `auto` lets the server allow a call on its own evaluation, so it is not a human checkpoint.

Since the payout tool is a custom tool, the marketplace's application runs it, and the default policy is `always_allow`. The application should not run a call until a person has approved it.